One clean sandbox per session is a layout that the `ant` CLI supports for self-hosted Claude Managed Agents. You write a script that starts a container, and you set that container's entrypoint to `ant beta:worker run --workdir <dir>`, or to the SDK worker (`EnvironmentWorker`) when the session relies on memory stores, which the CLI worker does not mount. The poller then calls your script every time there is a work item, once the script is supplied through the `--on-work` flag:

```sh
ant beta:worker poll --environment-id env_... --on-work ./new-sandbox.sh
```